`default: "allow"` is a macOS setting of Anthropic Sandbox Runtime (srt) that restricts only the network and the ways a command could get another program to use it. Those ways are Apple Events, Launch Services, launchd jobs, Mach services, mounts, signals, raw packets, Unix sockets and typing into the terminal. Everything else is allowed unless `filesystem.default` is `"deny"`, which keeps the full sandbox. A command wrapped with filesystem lists or credential env rules of its own keeps the default profile.